A QA tester runs an autonomous app-building agent once and it finishes normally. She starts a second session, and within about seven seconds the GitHub issue is labelled complete. She wants to know why a re-run ends almost immediately.

LEARNINGS.md in the archived anthropics/riv2025-long-horizon-coding-agent-demo repository blames a stale `agent_state.json`. A normally completed session leaves `desired_state: "pause"` in that file on EFS, the storage that persists across container restarts.

On the re-run, two things happened. The subprocess found the leftover state, entered `_handle_pause_mode()` and blocked. Meanwhile the outer loop in `bedrock_entrypoint.py` read "pause" after its 5-second startup delay and called `release_github_issue()`, which marked the issue `agent-complete`. The elapsed time was about 7 seconds. The fix that was applied deletes the stale file before a fresh session starts.